Every morning Greg, an operations manager, types the same request into Claude and points it at a folder of notes on his laptop. He would like that to happen without him.

A scheduled task in Claude Cowork runs on its own at a time he sets. He can create one in either of two ways: ask Claude to set up a scheduled task, or open **Scheduled** in the sidebar and add a new one.

His laptop folder adds a condition. For a scheduled task to use a folder on his computer, the computer must be on and awake, with the Claude desktop app open, so that Claude can access it. Greg therefore leaves the laptop running with the app open at the scheduled time, instead of shutting it down the night before.